**Q: Pretty sure my certificate is broken: hitting port 8080 of the MCP tunnel proxy over HTTPS with curl gives `wrong version number`. Should I regenerate it? This is on Claude Platform.**

That error isn't a reason to regenerate anything. For MCP tunnels on Claude Platform (research preview), `curl https://<proxy>:8080` is expected to fail with `wrong version number`. The proxy's listener is plaintext WebSocket, and TLS happens inside the WebSocket stream, so an ordinary HTTPS request to that port doesn't meet a TLS endpoint.

To check that the tunnel works, send a request through a Managed Agent or the Messages API instead. A real certificate rejection looks different: when Anthropic rejects the proxy's certificate during inner TLS, the proxy logs `tls handshake failed`.